Authless mode, in which a hosted MCP server accepts requests without authentication, leaves the server with no per-user identity. Anthropic's `mcp-server-dev` plugin gives two reasons in the abuse-protection reference of its `build-mcp-app` skill. First, authless mode has no token. Second, the stateless transport gives no session ID. With both missing, the server receives neither of these values to tell one user from another.